**Looking up groups in a Claude Enterprise tenant**

To see which RBAC Groups exist in a Claude Enterprise tenant, a caller of the beta Claude API sends a GET request to the collection path; this operation is called List RBAC Groups.

```
GET /v1/organizations/rbac_groups
```

If only one group is wanted and its ID is known, the ID is appended to that path instead. That lookup by ID is the Get RBAC Group operation.

```
GET /v1/organizations/rbac_groups/{rbac_group_id}
```